Hana is configuring a browsing agent and wants to adjust settings for two individual actions, such as waiting and triple-clicking, rather than for the whole group. She needs to know where those settings go and what to call each action.

The Claude beta Messages API provides `BetaBrowserToolsetConfigs`, the per-member configuration for `browser_toolset_20260801`. A member is one tool within the toolset. The object has one optional field per member tool, and each field is keyed by the member name.

That name is the same one the member's `tool_use` blocks carry in their `name` field. A block arriving with `name: "wait"` corresponds to the key `wait`, and one with `name: "triple_click"` corresponds to the key `triple_click`. Hana can therefore take the keys directly from the calls she already handles. The overrides for those two members are described by `BetaBrowserWaitConfig` and `BetaBrowserTripleClickConfig`.